**Letting Claude read an organization's private repository**

When a private repository belongs to a GitHub organization that you don't administer, the way to get Claude access is to request it. The organization's administrators then receive an email notification from GitHub. For your own repositories you can grant Claude access directly, either to every one of them or to specific ones you choose. Both choices, which support Claude's GitHub integration, are found on the Claude GitHub App installation page on GitHub.